Five IAM actions have to be allowed for the role that creates scheduled agent sessions on Claude Platform on AWS, and they are split across two places. The role's permissions cover `sts:GetWebIdentityToken`, `sts:TagGetWebIdentityToken` and `aws-external-anthropic:CreateSession`. Its trust policy covers `sts:SetSourceIdentity` and `sts:AssumeRole`, granted to the service principal `aws-external-anthropic.amazonaws.com`. A role prepared this way is the one named in an agent's `execution_identity` for scheduled deployments, a beta feature of Claude Managed Agents.